**Three inputs to the harness-integrity gate**

The harness-integrity gate belongs to the runner in the eval scaffold used by `/claude-api hillclimb`, the loop that improves a Claude-powered app against a fixed eval. It builds one hash from three inputs: the runner's own file, any lockfile located beside the runner or in the directory it is run from, and the files named in `_state.json.harness_paths`. Its job is detecting change in those inputs and nothing more. Edits inside `node_modules/`, a different interpreter or SDK version, and changes to files absent from `harness_paths` all leave the gate silent.